Kwame teaches chemistry and wrote a set of lab-report grading instructions for Claude. He listed his ZIP file and saw the folder in the right place, but that told him nothing about whether the file inside is written correctly.

He is building a custom skill, a folder whose `SKILL.md` file holds frontmatter and instructions that Claude loads for matching tasks. Archive shape and contents are separate checks, and there are three ways to examine the contents before uploading:

- Run `skills-ref validate`, from a reference tool that checks frontmatter against the Agent Skills specification, the standard that skills follow. It must be installed first.
- Run `claude plugin validate`, which parses the frontmatter of each skill inside a plugin folder.
- Ask Claude to review the folder against the Agent Skills specification.

Since Kwame would rather not install anything, he picks the third option and asks Claude for the review.